**Q: An `npx` MCP server is fine for my own prototype but a bad way to distribute one. Correct?**

Yes, that matches the `build-mcp-server` skill in the mcp-server-dev plugin. It calls a local stdio server, meaning a script launched through `npx` or `uvx` on the user's machine, fine for personal tools and prototypes but not recommended for distribution. It gives three reasons: users need the right runtime, the author can't push updates, and the only distribution channel is Claude Code plugins.

The skill tells Claude to recommend local stdio only as a stepping stone. If the user insists on it, Claude is told to scaffold the server anyway and note the upgrade path to MCPB, the format that packages a local server with its runtime.